**Doesn't `EnvironmentWorker` catch SIGTERM for me? I expected my self-hosted Managed Agents worker to shut down cleanly on deploys.**

It installs no signal handlers, so you must turn SIGTERM and SIGINT into cancellation yourself. With the TypeScript SDK, abort the worker's `signal`. With Go, cancel the context. With Python, cancel the task running `run()` or `handle_item()`:

```python
import asyncio, contextlib, signal
from anthropic import AsyncAnthropic
from anthropic.lib.environments import EnvironmentWorker


async def main() -> None:
    async with AsyncAnthropic() as client:  # the worker uses the work secret
        task = asyncio.create_task(EnvironmentWorker(client, workdir="/workspace").handle_item())
        loop = asyncio.get_running_loop()
        for signum in (signal.SIGINT, signal.SIGTERM):
            loop.add_signal_handler(signum, task.cancel)
        with contextlib.suppress(asyncio.CancelledError):
            await task


asyncio.run(main())
```

This example is a per-session container entrypoint. For a graceful stop, send SIGTERM and wait 30 seconds or more before any hard kill, so the cancelled worker can upload changed memory store files.